**Turning off permission alerts in Claude Desktop and VS Code**

From v2.1.233, Claude Code hosted by Claude Desktop or the VS Code extension runs `permission_prompt` Notification hooks roughly six seconds after a permission request, whether or not you're typing. These hosts route requests through the Agent SDK's `canUseTool` callback, and the same timing applies to any session that does so. An earlier answer, from you or from a `PermissionRequest` hook, means the notification hook is skipped. To stop it entirely in such sessions, assign `1` to `CLAUDE_CODE_DISABLE_PERMISSION_PROMPT_NOTIFY_HOOKS`.